**Relative cost of Opus, Sonnet, and Haiku in Claude Code**

Opus costs several times more per turn than Sonnet in Claude Code, and Sonnet in turn costs more than Haiku. A turn is one prompt sent to the model along with its context. Because of this gap, putting Opus on routine work is the fastest way to drain a daily limit. Match the model to the job instead: Opus for most coding, Sonnet for lighter well-scoped tasks, Haiku for quick mechanical edits. Exact versions appear under `/model`.